Kwame administers the Microsoft Foundry resource through which his manufacturing firm uses Claude. A developer asks him how to look up a skill's newest edition, having seen only commands that send a bearer token to `api.anthropic.com`.

On Microsoft Foundry, the Get Skill Version request of the beta Skills API differs from that form in its host, its path prefix and its authentication header:

```bash
curl https://$ANTHROPIC_FOUNDRY_RESOURCE.services.ai.azure.com/anthropic/v1/skills/$SKILL_ID/versions/$VERSION \
    -H 'anthropic-version: 2026-10-21' \
    -H "api-key: $ANTHROPIC_FOUNDRY_API_KEY"
```

The host starts with the Foundry resource, followed by `.services.ai.azure.com`. The path gains an `/anthropic` prefix ahead of `/v1/skills/{skill_id}/versions/{version}`. The Foundry API key goes in an `api-key` header. Kwame tells the developer to set `SKILL_ID` to the skill's identifier and `VERSION` to `latest`, which selects the skill's most recent version.